The end-to-end evaluation recorded in the July 2024 Claude Cookbook guide "Retrieval augmented generation" tested the RAG pipeline's final answers on 100 questions, taking roughly 6 seconds for each. That run used Claude 3 Haiku to generate answers and Claude 3.5 Sonnet to judge them. It printed running accuracy as it went:

```
Processed 20/100 questions. Current Accuracy: 0.6000
```

The guide warns that its evaluations can take a while and that running them in full may hit rate limits, depending on the usage tier. It suggests skipping the full end-to-end evaluation to conserve tokens.